**I'd like a tidy folder per Claude Managed Agents session with the downloaded files in it. How should my Java code name things on disk?**

Use IDs for both levels: the session ID for the directory and the file ID for each file. Leave `entry.filename()` out of the path, since the agent or the uploader chose that name. It's fine for display, such as printing beside the ID. With the Anthropic Java SDK, where `page` is the session-scoped result of `client.beta().files().list(...)`:

```java
var outDir = Files.createDirectories(Path.of("session_files", session.id()));
for (var entry : page.autoPager()) {
    if (!entry.downloadable().orElse(false)) continue;
    try (var download = client.files().download(entry.id())) {
        Files.copy(download.body(), outDir.resolve(entry.id()), StandardCopyOption.REPLACE_EXISTING);
    }
    System.out.println(entry.id() + " " + entry.filename());
}
```

The printed line tells you which saved file carries which filename.